**Q: The preserved-thinking migration probe printed a list of modifications to my captured Claude request. What exactly does it alter, and should I worry?**

The probe is the tool that replays captured requests against the Claude API to measure dropped thinking blocks, and it prints every change it makes. Besides adding the `thinking-binding-controls-2026-08-01` beta header and the `block_binding` field, it:

- caps `max_tokens`
- turns `stream` off unless you ask for it
- sets `tool_choice` to `none`
- sets `temperature` to 1 and removes `top_p` and `top_k`
- makes the thinking type `adaptive`, whether the capture had none, `enabled`, `between_tools` or `disabled`

No need to worry: none of these alters the check's verdict, and `system`, `tools` and `messages` are sent exactly as captured.